**Side by side: Can view and Can manage for the Security posture page in claude.ai**

**Can view** and **Can manage** are settings in one row. Custom roles are set up on the Roles settings page (https://claude.ai/admin-settings/roles) under **Organization settings**, which is also where they are assigned to groups. Where a custom role's **Admin permissions** tab includes a **Security posture** row, these settings in it can open the Security posture page to a member whose role type is **Custom**. **Owner access** is a different row on that tab and is not compared here.

| Action on the page | **Can view** | **Can manage** |
| --- | --- | --- |
| See the page | Yes | Yes |
| Read every comment displayed to an Owner | Yes | Yes |
| Attest | No | Yes |
| Clear an attestation | No | Yes |
| Turn the page off and on | No | No |

*Where they match.* Reading is identical, because role has no effect on which comments the page displays. Either setting shows comments that colleagues saved and comments that predate the member's access. Either one also shows "reasons", which is what the page calls comments on an accepted risk for an automatic control or an information-only control. Neither setting reaches the switch that turns the page off and on.

*Where they differ.* **Can view** is the read-only level. **Can manage** lets someone who is not an Owner do the attesting and clearing, and it adds the ability to replace and delete comments, whether the member wrote them or someone else did. A cleared attestation loses its comment permanently.

The choice between the two settings therefore controls what a member can change, and it leaves the set of readable comments the same.